Developers who reach Claude through a cloud provider can still have tool calls run automatically by an SDK. On AWS, support covers Amazon Bedrock, including bedrock-runtime, and Claude Platform on AWS. For Google, it covers Claude Models on Google Cloud in both the Anthropic managed and Google managed forms. Microsoft Foundry is included, and so is the Claude API itself. The feature on all of them is the tool runner, offered at beta status.